**Will turning on a mobile restriction wipe people's Claude chats?**

Nothing gets deleted from the user's account. What can change is the copy stored on the phone, and that depends on the app version.

With the Mobile app restriction setting on (Team and Enterprise plans), newer Claude Mobile app versions may hide your organization and later remove its saved copy from the device. Unsent drafts are part of that copy. Older versions are blocked as well, but they leave saved data in place and may display a generic error. A phone that's offline also holds on to its copy, so you can't count on the restriction to clear every device.